**Shared container, separate threads (Claude Managed Agents multiagent sessions, beta)**

The container and its filesystem are common to every agent in a multiagent session: the coordinator, which delegates, and the subagents, which receive the delegated work. Context is kept apart. Each agent runs in a thread of its own, a context-isolated event stream with its own conversation history. Two subagents therefore work against the same files while neither one's conversation appears in the other's history.